Testing a review or approval that a person performs means checking five things: that the performer was the right person and held proper authority, that the work met the required timeframe, that a signature, initials, email or system log evidences the review, that the reviewer had enough information to review effectively, and that exceptions were identified and handled appropriately. These are the key attributes for manual controls in audit-support, the SOX 404 skill in the finance plugin of Anthropic's knowledge-work-plugins repository.